To be told when a Model Context Protocol (MCP) server's tool list changes, a client on protocol version `2026-07-28` opens a `subscriptions/listen` stream and requests the `toolsListChanged` filter. Each change then arrives as a `notifications/tools/list_changed` message. Before subscribing, the client can check in the `server/discover` result whether the server offers tools and is able to honor that filter. A server that does both advertises the capability `"tools": {"listChanged": true}`.